The settings history limit in the beta Claude Code Managed Settings API caps the stored versions of an organization's settings documents. After an organization reaches it, these actions are refused: creating or deleting an RBAC Group's settings, creating or clearing the default settings, and reordering the groups. Changing the managed settings mode still works, with one exception: a mode change that would copy the organization settings into a new default.